**Q: My TypeScript Managed Agents client uses a basic `for await` loop over the event stream. Is that enough for production, with real users approving tool calls?**

Start from the reference custom tool loop for Claude Managed Agents (beta, under `client.beta.sessions`) when real users depend on the client and either of two conditions holds: a call can need approval, or a call can take over 325 seconds. A custom tool is one that your own code runs when an `agent.custom_tool_use` event arrives.

The simple streaming loop has gaps that matter here. It doesn't handle dropped streams or restarts, and it stops on a tool error or a failed send. It also still runs a tool if an interrupt closes the call during approval. The reference loop handles all of these.